`agents/comparator.md` describes how to do a blind A/B comparison between two outputs. The file is part of skill-creator, the skill in Anthropic's claude-plugins-official GitHub repository that creates skills and iteratively improves them. It holds instructions for a specialized subagent, and Claude reads it when that subagent has to be spawned. Blind comparison requires subagents, so the skill's Claude.ai instructions say to skip it there, since Claude.ai does not have them.